`content` on a `role: "user"` message becomes an array, not a string, when a Claude API request pairs an image with a question. The array holds an image block and then a text block with the prompt. The TypeScript SDK sends it through the ordinary `client.messages.create` call used for text-only requests.

```typescript
const response = await client.messages.create({
  model: "claude-opus-5-6",
  max_tokens: 16000,
  messages: [
    {
      role: "user",
      content: [
        { type: "image", source: { type: "url", url: "https://example.com/image.png" } },
        { type: "text", text: "Describe this image" },
      ],
    },
  ],
});
```